**Our techs write close-out notes like "fixed," and the photos they send are often hard to read. How does the Claude for Manufacturing breakdown skill cope with evidence that thin?**

The breakdown-diagnosis skill in Anthropic's Claude for Manufacturing plugin has a rule for each kind of weak evidence. With terse close-out notes such as "fixed," "repaired" or "OK now," it tells Claude to report the coverage honestly rather than over-read them. With ambiguous photos, Claude is to describe what is visible and name what cannot be told apart from the image. When the evidence supports two candidate causes equally, the skill has Claude present both and not break the tie artificially.